A request for three days of hourly tokens from Claude's legacy usage report returns just 24 buckets at first, the default for `1h`. Raising the page size helps up to 168. Daily reads start at 7 and top out at 31, while minute reads start at 60 and top out at 1,440. Beyond that, keep following `next_page` while `has_more` is true; paging may run faster than the roughly once-a-minute pace expected of repeated polling. These bucket counts are what `limit` means on the Admin API's `usage_report/messages` and the daily `cost_report`.